**Traffic class as the unit of preserved-thinking validation**

A traffic class, such as an interactive chat path or a background agent loop, counts as its own harness in a preserved-thinking migration, the work of keeping replayed Claude `thinking` blocks matched to the conversation that produced them. Sharing one API key does not merge two classes. Each gets a separate break profile (the account of where its conversations break), separate fixes and separate validation, so the classes are noted when the migration's scope is set.